Kwame, a consultant, would prefer not to paste a key into yet another project file on his laptop. He also wants replies to type themselves out as they are written.

For local use, the Chat SDK × Claude Managed Agents quickstart in anthropics/claude-quickstarts accepts Anthropic auth in two ways. He can uncomment and fill in `ANTHROPIC_API_KEY` in `.env`, or leave the key out and run this once:

```
ant auth login
```

The second route works because the Anthropic SDK discovers CLI credentials.

His other wish depends on his organization. Token previews, the streaming of a reply as it is generated, are part of the 2026-07-01 Managed Agents update and require an organization that has it. Without that, the quickstart still works, but every reply posts whole.